**Chat/session tag reporting: GA? Which header?**

It is in beta, not generally available. Usage and Cost Analytics API reports that include chat and session tags are open to eligible Claude Enterprise organizations, and the beta header for the feature is `analytics-usage-cost-2026-08-24`.

For context, chat and session tags are labels, such as a cost code, placed on work outside claude.ai projects: chats, Claude Code sessions and Cowork sessions. In the Python SDK, the cost report call lives under the beta namespace, as `client.beta.organization.analytics.cost.list`, where `client` is an `anthropic.Anthropic()` instance that uses an Analytics API key.